**Preflight checklist before running `ant` against Claude Models on Google Cloud (Anthropic managed)**

Work through the list on any machine where the `ant` CLI has also been used with the Claude API. It assumes the latest `ant` (1.43.0 or later) and that the Google Cloud project and workspace ID are already set.

*Credentials that would win over the Google Cloud settings*

- [ ] `ANTHROPIC_API_KEY`, `ANTHROPIC_AUTH_TOKEN` and `ANTHROPIC_PROFILE` are unset.
- [ ] No command includes `--profile`, `--api-key-stdin` or `--auth-token-stdin`.
- [ ] All five of Anthropic's Workload Identity Federation variables are unset: `ANTHROPIC_FEDERATION_RULE_ID`, `ANTHROPIC_ORGANIZATION_ID`, `ANTHROPIC_SERVICE_ACCOUNT_ID`, `ANTHROPIC_IDENTITY_TOKEN` and `ANTHROPIC_IDENTITY_TOKEN_FILE`.

A single survivor from this group is enough to cause trouble, because each item outranks the platform's settings individually.

*Options the platform rejects or doesn't use*

- [ ] `ANTHROPIC_WORKSPACE_ID` is unset and `--workspace-id` is left out. Both produce a header that the platform refuses.
- [ ] Nothing depends on `--base-url` or `ANTHROPIC_BASE_URL`, since neither is used here.
- [ ] No step runs `ant beta:worker`, which isn't supported on this platform.

*Where the token goes*

- [ ] `ANTHROPIC_GOOGLE_CLOUD_BASE_URL` is either unset or set on purpose, and the same goes for `--google-cloud-base-url`. These two override the URL, and the overriding address receives the Google token. A value left from an old experiment should be unset.

*Sign-in and confirmation*

- [ ] Sign-in was done with `gcloud auth application-default login`. `ant auth login` has no role on this platform.
- [ ] `ant auth status` names `Google Cloud` as the active credential. If it names something else, return to the first group.